# How the amendment-history skill lays out a full summary

The amendment-history skill, part of the commercial-legal plugin in Anthropic's claude-for-legal repository, has two modes. Mode 1 summarizes every change across a base agreement and its amendments, and it follows a fixed template.

The heading block gives the date of the base agreement, the number of amendments with their date range, and the last-amended date. Three parts follow it: "What changed — chronological", "Net current state" and "Watch items".

The chronological part has one entry per amendment. An entry carries a one-sentence purpose, taken from the recitals or clear from context, and the skill tells Claude to omit the purpose rather than guess when it is not stated. Below the purpose come the material changes: provisions that were changed, with what they said before and what they say now in plain English, provisions that were added, and provisions that were deleted.

The second part collapses that history into a table of four columns:

```markdown
| Provision | Current position | §Ref | Last changed |
|---|---|---|---|
| [clause] | [plain English summary] | §[X.X] | Amendment N, [date] |
| [clause] | [unchanged from base] | §[X.X] | Base agreement |
```

"Last changed" names the amendment and its date, or the base agreement when the clause was never altered.

One rule governs all Mode 1 findings. Each must include an inline section reference, so that a reader can verify it against the contract without searching. The skill's own example reads: "Termination for convenience (§12.3): Added. Customer may terminate on 90 days written notice with no fee after the initial term." When a provision spans several sections, or was renumbered across amendments, all of its references are cited.